A locksmith supply shop runs a help chat on the Claude API, and once in a while a visitor asks something that Claude declines before writing a word. The developer keeps a usage meter that estimates spend, and it adds a cost for every call, declined or not.

That meter overcounts. On June 2, 2026, the Claude API stopped billing requests that return `stop_reason: "refusal"` when Claude has generated no output. `stop_reason` is the response field that says why a response ended. A week later, the June 9, 2026 launch of Claude Fable 5 stated the same rule for that model: a request refused before any output is generated is not billed.

The meter should therefore record zero cost when both conditions hold: the stop reason is `"refusal"`, and Claude produced no output. The no-charge rule does not describe refusals that arrive after output has begun.